# How to publish an MCP server to the MCP Registry and confirm it is listed

The MCP Registry hosts metadata about Model Context Protocol (MCP) servers, and `mcp-publisher` is its official command-line tool. The Registry is currently in preview, so breaking changes or data resets may occur before general availability.

**1. Prepare the metadata and log in.** Publishing comes last. Before it, you need a `server.json` file that describes the server and an authenticated session. With GitHub-based authentication, run these commands in the server's project directory, editing the generated template as necessary:

```bash
mcp-publisher init
mcp-publisher login github
```

**2. Publish.**

```bash
mcp-publisher publish
```

The tool names its destination, `https://registry.modelcontextprotocol.io`, and on success reports the server name and version:

```text
Publishing to https://registry.modelcontextprotocol.io...
✓ Successfully published
✓ Server io.github.my-username/weather version 1.0.1
```

**3. Check the listing.** Ask the MCP Registry API for the server by passing its name in the `search` query parameter of the `/v0.1/servers` endpoint:

```bash
curl "https://registry.modelcontextprotocol.io/v0.1/servers?search=io.github.my-username/weather"
```

**4. Read the response.** The API answers with JSON whose top-level `servers` key holds an array. A server that was published successfully has its metadata in that array. Abbreviated, the response looks like this:

```text
{"servers":[{ ... "name":"io.github.my-username/weather" ... }]}
```

Compare the `name` in the array with the name that `mcp-publisher publish` printed. In this example both are `io.github.my-username/weather`; substitute your own server name in the `curl` URL.